On Monday mornings a wealth adviser prepares for a week of client calls. One client asks about a single company, another holds an exchange-traded fund, a third worries about a foreign economy, and several want to know who reports results soon. He also needs fresh ideas within one industry.

With Bigdata.com, a Claude marketplace listing, he can handle these jobs in Claude. Users can pull tearsheets, which are summary sheets on one subject, for a company, an ETF, a country or a market. They can check the earnings calendar, and they can screen names by sector or metric. The adviser would pull a company, an ETF and a country tearsheet for the first three clients, consult the earnings calendar for upcoming reports, and run a screen by sector for new candidates.